**I'm new to this repo and want to add a sample program to the Anthropic C# SDK. My understanding is that the code generator leaves the examples folder alone. Can you confirm?**

Confirmed. In the anthropics/anthropic-sdk-csharp repository, CONTRIBUTING.md states that the generator will never modify the contents of the `examples/` directory. The distinction matters because most of the Anthropic SDK for C# is generated code, and manual patches to that code, although they persist between generations, may run into merge conflicts with changes from the generator. Files under `examples/` sit outside the generator's reach, so a sample program you place in that directory won't be altered by a generator run.